**The `refused` state of `command_lifecycle`**

`refused` is a terminal state of `command_lifecycle` in the Claude Agent SDK for TypeScript, added in version 0.3.238. It is reported for a cross-session peer message, meaning a message from another session, that the session's receive-side policy declines. Before 0.3.238, a message declined in this way produced no lifecycle frames at all, so the new state gave that outcome an explicit ending.